ai-visibility-baseline is a skill included in the AI Visibility - Automations.app plugin, which is listed in the Claude marketplace on claude.com. The listing says that it defines a defensible cross-assistant brand visibility baseline. Two inputs are named for that baseline: sampled prompts and captured responses. The plugin as a whole is described as instruction-only, with no live integration.